Norwegian Bank Investment Management (NBIM), which manages Norway's sovereign wealth fund, had employees report after its Claude rollout that they could focus on more strategic, enjoyable work rather than tedious tasks. Anthropic's financial services guide to building autonomous AI agents quotes NBIM's Head of Service Provider Management: "I can now move on from tedious requirements writing to improving our processes, following up more on vendors, or doing greater budgeting."